The owner of a home-cleaning service has steady sales but a nagging sense that clients are less happy than they were. The growth-pulse skill in Anthropic's Small Business plugin looks at sentiment, meaning signs of how customers feel, and treats it as the leading indicator in its brief because it moves before revenue does.

The skill draws on four kinds of evidence:

- Public reviews supply recent Google, Yelp and industry-site reviews, found via web research.
- PayPal and Stripe supply dispute and chargeback counts and reasons.
- Gmail or Microsoft 365 supplies inbound complaints, cancellation requests and refund asks.
- HubSpot supplies ticket volume and themes, if support runs through the CRM.

If nothing is connected, he can paste in his recent reviews, which the skill accepts as its sentiment input.